Once retrieval tools are removed from an agent, nothing forces the model through its investigation in the intended sequence. The Claude Cookbook handled this on August 9, 2026 when turning a claims agent into single-shot requests for the Claude Batch API. Records from the standard investigation (`get_claim`, `get_policy`, `get_customer_history`, `check_fraud_signals`) came first in the message, and the procedure was rewritten as an order for reading them. The message stated that no more records could be requested and told the model to decide by calling exactly one terminal tool. A helper named `casefile` built that message.